**Question:** New to the Claude API here. I want to give Claude web search, and I see both a "type" and a "name". Which is which?

**Answer:** The web search tool in the Claude API beta Messages endpoint (`POST /v1/messages`) needs both fields. The `type` carries the version of the tool, with values such as `"web_search_20250305"` or `"web_search_20260209"`. The `name` is `"web_search"` in both of those versions. That name is how the model calls the tool, and it is how the tool appears in `tool_use` blocks. A minimal definition looks like this:

```json
{"type": "web_search_20250305", "name": "web_search"}
```

To use the other version, change only the `type`:

```json
{"type": "web_search_20260209", "name": "web_search"}
```